**Q: Just cloned anthropics/anthropic-sdk-php. Setup steps?**

Run Composer's install command. The Anthropic SDK for PHP repository manages its dependencies with Composer, and its contributing guide gives this as the setup step:

```sh
$ composer install
```

There is a second route if you prefer it. The repository ships a bootstrap script, which the guide offers as an alternative:

```sh
$ ./scripts/bootstrap
```

The contributing guide for anthropic-sdk-php presents these as two ways to set up the repository, so you pick one or the other.